**Building a research team lead that can ask a stronger model**

To have one agent farm research out to two specialist agents, synthesize their reports and consult a more capable model when needed, list all three in a coordinator roster. In Claude Managed Agents (beta), using Python with `anthropic>=0.121.0`, this example runs the coordinator on `claude-sonnet-5-5` with `claude-opus-5-5` as advisor. An ineligible model pairing returns a 400 at creation. The whole setup is one call to `client.beta.agents.create`, with real IDs replacing the shortened ones.

```python
import anthropic

client = anthropic.Anthropic()
BETAS = ["managed-agents-2026-04-01"]

client.beta.agents.create(
    name="research_coordinator",
    model={"id": "claude-sonnet-5-5"},
    system="Delegate research to your specialists, then synthesize their reports.",
    tools=[{"type": "agent_toolset_20260401"}],
    multiagent={
        "type": "coordinator",
        "agents": [
            "agent_01Res...",  # specialist by ID
            {"type": "agent", "id": "agent_01Aud...", "version": 3},
            {"type": "advisor", "model": "claude-opus-5-5"},  # advisor
        ],
    },
    betas=BETAS,
)
```